**In the Tamberwick Home example from single-agent-loop-kit, what does the support agent look like once the whole migration is finished?**

The finished version lives in `single_loop/`, inside `examples/support-desk` of Anthropic's single-agent-loop-kit repository on GitHub. Tamberwick Home is a made-up appliance retailer, and its support agent starts out in `app/` as a router sending work to six specialist subagents, each with its own prompt, tools and context. After the whole plan, the same agent runs as one loop with one skill and eight tools. One subagent remains, called as a tool, and there is one handoff. The example's README describes `single_loop/` as one end state, and it warns against copying `app/` as a starting point, because its gaps are left in for the audit.